**Claude 3 Sonnet for high-throughput tasks**

Claude 3 Sonnet offered the best balance of intelligence and speed for high-throughput tasks, according to the evaluation set in the Claude Cookbook's Retrieval Augmented Generation guide (July 2, 2024). Sales forecasting and targeted marketing were the example tasks. The recommendation was written for the Claude 3 models. In the guide's recorded evaluation, a generated answer that chose Claude 3 Haiku for this work was marked incorrect.